**`$client->beta` and `client.beta` in PHP, TypeScript, Ruby and Python**

`$client->beta` is the Claude PHP SDK's namespace for calling the Claude API with beta (experimental) features, and `client.beta` is its counterpart in the TypeScript, Ruby and Python SDKs. All four take beta names through `betas`.

PHP:

```php
betas: ['feature1', 'feature2']
```

TypeScript and Ruby:

```typescript
betas: ["feature1", "feature2"]
```

Python:

```python
betas=["feature1", "feature2"]
```

The SDK turns the list into the `anthropic-beta` request header.